**Claude Mythos Preview thinking blocks**

Claude Mythos Preview has two destinations that keep its reasoning on a model switch: Claude Fable 5 and Claude Mythos 5. Move the conversation to any other model, including Claude Fable 5.2 or Claude Mythos 5.1, and its thinking blocks aren't read. The API drops them for that request without an error or a charge, so you can keep sending the whole conversation unchanged.